**Settings copied from a plugin don't load**

Rui, a platform engineer at a publisher, had a search server working inside a plugin. To give it to every editor, he copied its settings from the plugin's `.mcp.json` file into the company's configuration for Claude Desktop on 3P. The server didn't appear, and the app reported a configuration error.

Rolling the connector out as a managed MCP server, which an organization deploys to users' devices through the `managedMcpServers` key, is the right approach. The field name was the problem. A plugin's `.mcp.json` file uses `type`, and Claude Desktop doesn't read `type` in a managed server entry. It needs `transport`, which is required on every entry other than a built-in server.

Rui replaces the field:

```json
[
  {
    "name": "internal-search",
    "transport": "http",
    "url": "https://mcp.example.corp"
  }
]
```